**Worked example: preparing a print release with Tumblr Posts Skills - Automations.app**

Suppose that an illustrator who runs a Tumblr blog plans to release a set of prints and has added the plugin Tumblr Posts Skills - Automations.app to Claude. The order below is one way to combine four of its skills, using the descriptions in the plugin's marketplace listing.

**Step 1: plan the post.** The illustrator starts with `tumblr-blog-post-brief`. This skill plans a Tumblr-specific post around one audience, a creative purpose, the blog identity, a format, the community context and evidence. Here the single audience might be existing followers, and the purpose is to introduce the prints.

**Step 2: write it.** A print release fits `tumblr-campaign-announcement`, which writes Tumblr-native launch posts, product announcements and creator drops. Because the prints are for sale, another part of its description applies: it writes commercial offers that are clearly disclosed.

**Step 3: check text and images.** Next comes `tumblr-accessibility-review`, which examines both text and media. It reviews for accessible structure, alt text (written descriptions of images), transcripts, contextual tags and mature-content labels where those are applicable. For an image-heavy post, alt text is the obvious item, and a transcript would matter if the post included a spoken video.

**Step 4: place it on the calendar.** Finally, `tumblr-editorial-calendar` plans an achievable publishing calendar. It separates regular queue slots from fixed-time scheduling, which matters here: the release post may need a set hour, while sketches can take ordinary queue slots. The skill also preserves draft states.